Teams using Claude Managed Agents on Amazon Bedrock work with a dedicated set of beta types in the Anthropic Terraform provider, and they put an Amazon Bedrock project in the provider block's `workspace_id`. Deletion protection covers agents and memory stores there. When a destroy proceeds, memory stores and memories are deleted, whereas an agent is archived for good. The types, each with a data source, are `anthropic_beta_bedrock_memory_store`, `anthropic_beta_bedrock_memory`, and `anthropic_beta_bedrock_agent`.